**Which chart version goes in the upgrade when I'm correcting an MCP tunnel domain, and where does the force flag belong?**

Use the chart version and digest that you recorded, and put `--set setup.force=true` after `-f values.yaml`. This applies to a Claude Enterprise MCP tunnel on Helm without Argo CD, with a server certificate that setup issues:

```bash
helm upgrade mcp-tunnel \
  oci://us-docker.pkg.dev/anthropic-public-registry/charts/tunnel:<chart-version>@<chart-digest> \
  -n mcp-tunnel \
  -f values.yaml --set setup.force=true &&
  kubectl -n mcp-tunnel rollout status deployment/mcp-tunnel &&
  kubectl -n mcp-tunnel get pods -l app.kubernetes.io/component=gateway
```

Prepare it before removing the stored domain, and run it immediately after, because new pods can't start until setup passes. Replace `mcp-tunnel` if your install has another name. A research preview tunnel in claude.ai must be on release 3.0.0 or later.